**I'm reviewing what Claude can call in Wispr Flow. Which tool names deal with meetings?**

Six of the 16 tools in the Wispr Flow integration for Claude concern meetings:

```
get_meeting
get_meeting_by_calendar_id
get_upcoming_meeting
list_meeting_series
list_upcoming_meetings
search_meetings
```

Three begin with `get_`, two with `list_` and one with `search_`. Two names are easy to confuse: `get_upcoming_meeting` is singular, while `list_upcoming_meetings` is plural. Users don't need to type these names, since the Wispr Flow listing in the Claude marketplace says Claude queries the account in natural language once it is connected.